**Avoiding a lockout around a Claude Enterprise go-live date**

Every user in an organization can be cut off from Claude at once during a move from a Team plan to an Enterprise plan if a spending cap set earlier on the Team plan is hit. The lockout is immediate and lasts until someone raises the cap or a new month starts. The setting responsible is the org-level spend limit, and an organization that configured one should think about raising it ahead of go-live.